When a mount or copy fails, or a `working_directory` cannot be created, in a Claude Managed Agents session on Amazon Bedrock with an `s3_mount` or `s3_object` resource, the Send Events request does not wait for the sandbox and still succeeds. The failure shows up among the session's events instead. The event type to watch for is `session.error`, which can also report causes beyond those three.